**SKILL.md and the context window**

SKILL.md, the main file of an Agent Skill, is loaded into context when Claude activates the skill in Claude Code. Skills share Claude's context window with your conversation, so the file's size has a cost. Cramming everything into a single 2,000-line file creates two problems: it occupies a lot of context window space, and it is unpleasant to maintain.